**The `Bootstrap skill count exceeds cap — truncating` log record**

`Bootstrap skill count exceeds cap — truncating` is a warning log record that Claude for M365 (the Claude Office add-ins on third-party platform deployments) sends to your OpenTelemetry collector at `{your_url}/v1/logs` when a bootstrap response holds more than 200 different skill names. Its `count` is the number of different names, and its `cap` is 200. The collector might not receive it for the bootstrap call made while setting up a new connection. Users also see a note atop the Skills list stating the organization's skill total and that Claude can use only 200.